**Q: Held messages expire after five minutes, right? So if my Claude Code background session gets one while I'm not attached, it's gone before I can see it?**

Not in that case. The approval dialog for a held cross-session message normally closes at the `dialogExpiry` deadline, five minutes by default, and the message is dropped. While no terminal is attached to a Claude Code background session, though, Claude Code leaves the dialog open past that deadline. Once you attach, you get a full deadline period to answer. If the dialog stays unanswered for that whole period, Claude Code closes it and drops the message. With the default, that gives you five minutes after attaching to choose **Approve** or **Deny**.